`MessageContentAggregator` and `BetaMessageContentAggregator` are two aggregator types in the Claude API C# SDK, and each belongs to a different kind of stream. An aggregator collects streaming events as the application reads them, so the SDK can supply the final message. `MessageContentAggregator` goes with streams started from `client.Messages`. `BetaMessageContentAggregator` goes with streams started from `client.Beta.Messages`.